Claude Opus 4.5 and Claude Haiku 4.5 have thinking off by default in the Claude Messages API. They return a 400 error when `thinking.type` is `"adaptive"`, and they accept `"disabled"`. The only type that makes them think is `"enabled"`, which selects extended thinking: Claude thinks against a token budget, and the request must include `budget_tokens` in the `thinking` object.